A city planner's assistant is drafting a briefing that touches on housing and jobs, with a short paragraph on rising prices. She wonders whether one tool inside Claude can supply government figures on all three subjects.

The USAFacts Government Data Connector for Claude covers them. Its listing invites users to ask about topics like unemployment, housing, inflation, federal spending and the national debt. The listing offers these as examples of what can be asked, and the data currently available is shown at https://usafacts.org/claude-connector/.

She starts each prompt with "use usafacts", the phrase that puts the connector to use, and then asks about housing, unemployment or inflation in turn. According to the listing, the answers are centered in real data from dozens of federal sources.